The organization's side of the shared responsibility model for Claude Enterprise MCP tunnels includes three access controls. It requires OAuth on each MCP server. It limits each MCP server to the tools that the server's purpose requires. It restricts network access to the proxy and to the MCP servers. The tunnel doesn't authenticate to MCP servers, and the proxy doesn't authenticate its caller.